**I'm new to estimating. When Claude for Manufacturing's intake skill calls one field "missing" and another "ambiguous," who is supposed to fix each one?**

In the `customer-inquiry-intake` skill of Anthropic's Claude for Manufacturing plugin, the two labels point to different people and different timelines. A missing field is one that nobody stated. It needs a question to the customer, the customer resolves it, and the wait is however long a reply takes. An ambiguous field is one where two sources disagree, such as two different delivery dates on two pages of the same inquiry. That one needs a decision, usually by the estimator. It is resolved in-house, sometimes after asking the customer, and it often takes minutes. As the estimator, you would send the missing items out as questions and usually decide the ambiguous ones yourself.